**How many JWTs should our token-refresh job fetch from the identity provider for a Linked billing back end? One feels like plenty.**

Plan on two if your federation rule leaves its audience blank. The back end presents a JWT in two places, and each checks the audience. Federation, for the Claude API, wants the rule's audience, which is `https://api.anthropic.com` for a blank rule. `auth.claude.com` wants a client assertion with exactly one audience, the **Expected audience** on your OAuth app's **Client authentication** tab. With a blank rule those values usually differ, so request a JWT per audience. The federation JWT goes in the file named by `ANTHROPIC_IDENTITY_TOKEN_FILE`, and the client assertion goes in the file named by `CLIENT_ASSERTION_FILE`. Linked billing is a beta feature of Claude Platform OAuth.